The Model Context Protocol (MCP) supplies a common layer between AI agents and external systems in the form of a protocol. An agent connects to a server that exposes a system's capabilities, with auth, discovery and rich semantics standardized. One remote server reaches any compatible client, including Claude, ChatGPT, Cursor and VS Code, in any deployment environment. Anthropic notes that MCP takes a little more upfront investment, and that the return is a portable integration with the semantics a feature-rich agent integration needs.